**Can Claude Tag search all our old conversations with it for a keyword?**

Full-text search across past sessions isn't available in Claude Tag. What it can do is look back: when you ask, it lists earlier sessions in the Slack channel and reads their transcripts. Because it works by listing and reading, you need to point it in the right direction by naming a timeframe or a topic.

A request to look back at last week's sessions, or at the sessions about the reporting format, gives Claude something to narrow down with. Reading past sessions is one of three ways Claude Tag memory accumulates, along with instructions you tell it to remember and facts it saves on its own while working.